# Troubleshooting custom widgets in Claude for iOS

These entries cover the widgets that Claude makes on request for iPhone and iPad, a beta on the Pro, Max, and Ultra plans. A connector is an app connected to Claude.

**Claude is missing from the Add Widget list.** iOS hides the widgets of apps that require Face ID or Touch ID. Touch and hold the Claude icon and tap "Don't Require Face ID."

**Claude is listed, but Widgets isn't.** Update to iOS 26.4 or iPadOS 26.4 or later, and update the Claude app to its latest version.

**"This widget isn't available for this account."** Your plan doesn't include widgets.

**The extra large size isn't offered.** That size needs an iPad, or an iPhone with iOS 27. If the widget is an older one, ask Claude to add the iPad size.

**The widget fails to load.** You may see "Fix with Claude." You can also ask for a fix in the chat where the widget was made, or open it in Artifacts and type in the box at the bottom, which starts a new chat. The newest Opus or Sonnet model makes the best widgets.

**"Update."** A new version needs more access, or it changes a widget fed by a scheduled task or a chat. Tap "Update," then "Allow" or "Update" in the Claude app. Other versions usually install by themselves.

**"Can't use Stripe," or a similar message.** Widgets can't use most finance, health, or fitness apps, some other connectors listed under finance or health, Claude Docs, Claude Data, or connectors that start Claude Code sessions.

**"Can't reach" a connector you added yourself.** Give the connector a short, plain name and try again.

**A website won't work.** Some widgets can't use sites that need a key.